"Summarize from here" is an option that Claude Code 2.1.32 added to the message selector. It allows partial conversation summarization, so that a portion of a conversation can be summarized. The same release of Claude Code, Anthropic's agentic coding tool, also updated the `--resume` flag: by default it re-uses the `--agent` value that was specified in the previous conversation.